**Verification passed for our Azure subscription, yet the Verification Portal didn't link it. I'm inclined to tear down the Azure side and start clean. We offer Claude to our own customers inside our product, if that matters.**

Don't tear anything down. Anthropic's Verification Portal confirmed access, so the Azure setup did its job and should stay exactly as you left it.

Your second point matters a lot. When your own customers use Claude through your product, you shouldn't attempt the link again; reach out to your account team. Organizations that aren't in that position follow a different path: they read the specific message the portal displayed, such as “This subscription couldn’t be linked”, and take the step that goes with it.